"Remote Control is disabled by your organization's policy" can appear in Claude Code even on a Pro, Max, or Ultra plan. In that case Claude Code is still signed in under a Team or Enterprise organization from an earlier login, so it checks that organization's policy for Remote Control, the feature for reaching a local session from another device. Run `/status` to see the plan and organization your sign-in uses, then sign in again under your current plan:

```bash
claude auth logout
claude auth login
```